Henrik runs the build pipelines at a logistics firm and is tired of storing a long-lived key for each automated job.

The Claude Code Base Action supports workload identity federation: it fetches the workflow's GitHub OIDC token, and the Claude Code CLI exchanges it for a short-lived access token. Five inputs configure this:

- `anthropic_federation_rule_id`: the `fdrl_...` rule ID, which requires the `id-token: write` permission
- `anthropic_organization_id`: the Anthropic organization UUID
- `anthropic_service_account_id`: the `svac_...` service account that the federated token acts as
- `anthropic_workspace_id`: a `wrkspc_...` workspace ID
- `anthropic_oidc_audience`: the audience for the GitHub OIDC token request

```yaml
permissions:
  contents: read
  id-token: write

steps:
  - name: Run Claude Code with workload identity federation
    uses: anthropics/claude-code-base-action@beta
    with:
      prompt: "Your prompt here"
      anthropic_federation_rule_id: fdrl_xxxxxxxxxxxx
      anthropic_organization_id: 00000000-0000-0000-0000-000000000000
      anthropic_service_account_id: svac_xxxxxxxxxxxx
```

Henrik removes `anthropic_api_key` and `claude_code_oauth_token`, since a static credential takes precedence and federation would not be used.